**I maintain our IAM roles. What's the correct way to let someone file rate limit increase requests on Claude Platform on AWS?**

The role needs two actions: `aws-external-anthropic:ListAccountRateLimitIncreaseRequests` to see the **Request higher limits** button, and `aws-external-anthropic:CreateAccountRateLimitIncreaseRequest` to send the form. Both are account-scoped, which leaves you two routes. Attach the `AnthropicFullAccess` managed policy, which grants both, or use a policy that allows each action in a statement with `"Resource": "*"`.

A statement whose resources are workspace ARNs grants neither action, even when it uses a `List*` or `Create*` wildcard. Don't assume another AWS managed policy covers them either. Open its policy document and confirm that each action is allowed by a statement with `"Resource": "*"`.